Error logs would have shown nothing when certain Claude API calls dropped to standard speed on June 29, 2026. The affected calls targeted `claude-opus-4-6` and asked for `speed: "fast"`; they still succeeded, now at standard speed and standard billing rates. Reading `usage.speed` in the response revealed which speed had been applied, and moving to Claude Opus 4.8 was the way to get the faster option again. The cause was the removal of fast mode for Claude Opus 4.6.